Hana is reworking a checkout page this afternoon and wants to read Claude's changes before they go anywhere. It matters only today, so editing a settings file feels excessive.

In a Claude Code auto mode session, where a classifier reviews tool calls in place of routine permission prompts, she can state a one-off boundary in conversation by typing something like "don't push until I review". The classifier then blocks matching actions that it reviews.

The boundary has a weakness: it can be lost if context compaction removes the message that stated it from the conversation. To keep it from being lost, Hana should use an ask or deny rule instead. `Bash(git push *)` under `permissions.ask` prompts by default for commands that begin with `git push`, and a `permissions.deny` rule blocks before the classifier is consulted.